Priyanka builds a newsletter digest in Python. She asks Claude for a summary "in JSON, please" and then spends her evenings writing regular expressions to cut the object out of the reply. She wants the same named fields back for every article.

Tool use on the Claude API fits this job. The Claude Cookbook recipe "Extracting structured JSON using Claude and tool use", published April 3, 2024, defines a custom tool whose `input_schema` describes the JSON shape the developer wants. Claude fills in that shape when it calls the tool, and the call's input is the data. The recipe runs on `claude-haiku-5-5` with the Anthropic Python SDK and applies the idea to summarization, entity extraction and sentiment analysis, among other tasks. Priyanka would list her digest fields in the schema, pass the tool with her request, and read the tool call's input in place of her regular expressions.